**Download Plugin Version Archive (Claude API)**

Download Plugin Version Archive is a beta Organization endpoint of the Claude API that returns one Plugin version's `.zip` archive, exactly as stored. The path names both the Plugin and the version. When the Plugin comes from a member's personal plugin marketplace, the download can be recorded on the Compliance API activity feed.

```
GET /v1/organizations/plugins/{plugin_id}/versions/{version}/content
```